Exporting `ANTHROPIC_API_KEY` gives `ant`, the Anthropic CLI that exposes Claude API resources as shell subcommands, a static API key to authenticate with.

```sh
export ANTHROPIC_API_KEY="<your key>"
ant models list
```

The variable sits in the first slot of the CLI's credential order, where the first match wins. A value left over from an earlier shell setup therefore overrides every login profile. From `ant` 2.17.0 there is one exception, a profile passed with `--profile`.